**Removing Auto mode from the Claude and Code tabs**

To take Auto mode away from users of Claude Desktop on 3P, an administrator changes one setting that covers both the Claude tab and the Code tab. Every user then has to quit Claude Desktop and open it again, because Auto mode disappears for a user only after that restart. The setting to turn off is **Allow Auto mode** (`autoModeEnabled`).